**Q: We named our trademark lawyers when we set up the ip-legal plugin. Am I right that the clearance memo uses that to say who should get the matter?**

Yes. The Recommended next steps section of the memo from `/ip-legal:clearance`, a skill in Anthropic's claude-for-legal repository, includes a routing line. It points to the trademark outside counsel or in-house IP counsel named in your practice profile, the file that the plugin's cold-start interview writes. That profile lives at:

```
~/.claude/plugins/config/claude-for-legal/ip-legal/CLAUDE.md
```

The routing line sits alongside specific next steps, such as the template's example "Full professional search across USPTO, state registries, common law sources, EUIPO, and UK IPO before adoption".